# Decision guide: when a field can be left out in the Claude Messages API

Several objects in the Claude Messages API define what happens when a key is missing. This guide covers a toolset configuration object, an image setting and a mouse action.

**Configuring `computer_toolset_20260801`?** The object is `ComputerToolsetConfigs`, keyed by member tool name.

- If a member's defaults are suitable, omit its key, and the defaults apply.
- If a member needs overrides, include its key. Any member of the toolset is accepted.
- If a name is not a member of this toolset version, do not send it. The fields cover the version's complete member set, and unknown keys are rejected.

**Controlling how an image is processed?** The object is `ImageTransformationsParam`, which configures the transformations the server applies to an image before the model observes it.

- To change the handling of a condition, set its key. A key names a condition that the server transforms images for, and the value selects the transformation.
- To keep the default behavior for a condition, omit its key.
- To keep all defaults, either omit the field or send an empty object. The two are equivalent.

**Reading a `triple_click` call from the computer toolset?** The input is `ComputerTripleClickInput`.

- With `coordinate` present, the left mouse button is triple-clicked at that (x, y) pixel coordinate.
- With `coordinate` omitted, the action uses the current cursor position.

The toolset's `type` action works from a single listed field: `ComputerTypeInput` takes a `text` string, which is typed on the keyboard.